`count-tokens`, spelled with a hyphen, is the `ant` CLI subcommand under `messages` that counts tokens against a Claude model. The `--model` flag takes the model ID, which should match the one used for inference. The `--message` flag supplies a user message, and `--transform input_tokens -r` finishes the command. For the file `CLAUDE.md` on `claude-opus-5-6`:

```sh
ant messages count-tokens --model claude-opus-5-6 \
  --message '{role: user, content: "@./CLAUDE.md"}' \
  --transform input_tokens -r
```